`inferenceGatewayAuthScheme: "sso"` lost its end date for third-party deployments in Claude Desktop v2.26454.0 (2026-10-06). If `inferenceCredentialKind` was not set, that release and later ones kept reading `sso` as `inferenceCredentialKind: "interactive"` after October 7, 2026. The change did not reach back to older versions, so earlier releases still stopped accepting the value on that date.